An operations lead at a clothing retailer tracks store openings in Claude Sheets, the beta spreadsheet built into Claude on Pro, Max, Ultra, Team, and Enterprise plans. His plan is to point a weekly slide deck and a dashboard at that tracker, so that their numbers follow whatever the cells say.

Claude Sheets doesn't allow that link. Docs, decks, and dashboards can't use a sheet as a data source, so none of them can be tied to his tracker.

He has other ways to show the figures. A chart can sit in the sheet itself: he selects the cells with numbers and chooses "Insert chart." He can click "Share" so that colleagues open the sheet directly. For work elsewhere, he can export it as an .xlsx or CSV file, or use "Send to" to continue in another tool.